**I've been setting up plugins for a while, and my understanding is that the HR plugin in Anthropic's knowledge-work-plugins repo only works with the servers listed in `.mcp.json`. Is that right?**

No. The `.mcp.json` file does pre-configure specific MCP servers, but it does not limit you to them: any MCP server in the same category works. Plugins in Anthropic's knowledge-work-plugins repository, the HR plugin (`human-resources`) among them, are tool-agnostic. Their workflows are written in terms of categories such as HRIS, ATS and email rather than named products. A team whose tool differs from the pre-configured one can connect an MCP server for its own tool in that category, and the workflow's category reference then means that tool.